**I heard everything Cowork does now works in any conversation, so can I open an incognito chat and have Claude build a spreadsheet or run a script there?**

Incognito chats are an exception. They still work in the new Claude experience that merges Claude Cowork and chat, but Claude can't create files or run code in them. A spreadsheet is a created file and running a script is running code, so both requests belong in a regular conversation.

This is a current limitation of the merged experience, which is rolling out in stages on Pro, Max, and Ultra plans and is available on Team and Enterprise plans where Chat and Cowork unified is turned on.